Complex and regulated businesses that want to provide their customers with a universal concierge are the users that Lorikeet names in its Claude marketplace listing. The concierge is made up of AI agents, and the listing says these agents operate over voice, over chat and over email. Lorikeet is the name of both the platform and its plugin on claude.com.